**`repos_truncated` and `read_only_repo_ids_truncated`**

`repos_truncated` and `read_only_repo_ids_truncated` are separate flags on a `github_access_changes` item in `ccr_agent_proxy_profile_updated`, the Activity Feed event for a Claude Tag Bundle change. The first is `true` when a long list of write access changes was cut. The second is `true` when a long list of read-only changes was cut. Read-only changes are GitHub IDs: `read_only_repo_ids_added` for repositories that became read-only and `read_only_repo_ids_removed` for those that stopped. The Claude Tag API is in beta and requires a Claude Enterprise organization.